Research Only is the shorter workflow of the clinical-trial-protocol skill in Anthropic's anthropics/healthcare GitHub repository. It executes just two steps and then produces a formatted research summary. Step 0 follows `references/00-initialize-intervention.md` and collects information about the intervention, meaning the device or drug under study. Step 1 follows `references/01-research-protocols.md` and covers clinical research and FDA guidance. When the metadata already marks a step as complete, that step is skipped with the message "✓ Step [X] already complete".